# Where compose-outreach gets its content and its format

In Anthropic's knowledge-work-plugins repository on GitHub, the partner-built Common Room plugin includes a skill called compose-outreach, which guides Claude in writing personalized outreach. The skill draws on several inputs, and each has a separate job.

| Input | What it supplies | When it applies |
|---|---|---|
| Common Room | Product and community activity, third-party intent signals, relationship history | First, for the target company or contact |
| Web search | External hooks such as funding, launches or interviews | When Common Room's signals are thin, or the user asks for external hooks |
| The user | Prior-conversation context or a reason to reach out now | When both lookups return little |
| `references/outreach-formats-guide.md` | Format rules, examples and tone guidelines | When writing the drafts |

Web search changes role when Common Room has little on the target. If there is no activity, no scores and no Spark (the contact's summary of persona, background and influence), the skill makes web search the source that personalizes the message.

The user's input matters at the next stage. When the search is also close to empty, the skill has Claude stop short of drafting, present only its actual findings, name the gaps and ask the user for the missing context.

The reference file serves a different purpose from the other three. Its detailed rules, examples and tone guidelines are given for each outreach channel, and the skill tells Claude to follow it when producing the email, the call script and the LinkedIn message.